A solo developer who runs a recipe site wants to fix the label on her agent's memory container right now, from a terminal, without writing a program. She has an API key in an environment variable.

One curl command against the Claude API's beta Update a Memory Store endpoint does it. A memory store is a named container for agent memories, and `$MEMORY_STORE_ID` holds its `memstore_...` ID:

```bash
curl https://api.anthropic.com/v1/memory_stores/$MEMORY_STORE_ID \
    -H 'Content-Type: application/json' \
    -H 'anthropic-version: 2026-10-21' \
    -H 'anthropic-beta: agent-memory-2026-07-22' \
    -H "Authorization: Bearer $ANTHROPIC_API_KEY" \
    -d '{}'
```

The fields to change go in the JSON body after `-d`. She replaces `{}` with, for example, `{"name": "recipe-notes"}`. The body can also carry `description` and `metadata`, and all three are optional. If the store is archived, the request fails with HTTP status 400.